**Q: I tried `profile = "prod"` to choose my AWS credentials for Claude Managed Agents on Bedrock in Terraform. Isn't that the argument for picking a profile?**

You want `aws_profile` instead. In the Anthropic Terraform provider, `profile` pins a Claude API configuration to a profile such as one from `ant auth login`, and it isn't available when `platform = "bedrock"`. Four other arguments are off the table on this platform too: `organization_id`, `api_key`, `auth_token` and `base_url`.

```hcl
provider "anthropic" {
  platform       = "bedrock"
  aws_region     = "us-east-1"
  aws_account_id = "123456789012"
  aws_profile    = "prod"
}
```

Without `aws_profile`, the provider signs with credentials from the default AWS credential provider chain. Either way, it stops unless the credentials belong to the account in `aws_account_id`.